Owen, a research assistant, copied a backup folder into his Cowork working folder with `cp -a`. The command reported an error, and several file names were missing afterward. The backup held hard-linked files, meaning one file on disk under several names.

Hard links can't be made in a folder connected to a Cowork session. On a folder that holds hard-linked files, `cp -a`, `rsync -H`, and `mv` from outside the connected folder report an error, and the copy has only one name of each hard-linked file. Extracting an archive that holds hard links does the same.

Owen should use `cp -r`, or `rsync` without `-H`:

```bash
cp -r ~/backup ./backup
```